**Sandbox, sign-in and deployment mode settings without an Admin Console badge**

Requiring the full VM sandbox, disabling Claude.ai sign-in and setting the deployment mode are three Capabilities settings in Claude Desktop on 3P (third-party deployments) that are not marked as working with the Admin Console. That leaves the default routes: an MDM profile, the local configuration file or a bootstrap server, subject to any label on the individual key. "Require full VM sandbox" is the key `requireCoworkFullVmSandbox`. "Disable Claude.ai sign-in" is `disableDeploymentModeChooser`, a key name that differs noticeably from its app name. "Deployment mode" is `deploymentMode`.